**Q: I picked IdP-managed in the Managed authorization setup for a Claude connector. Is it all done inside Claude from here, or do I have to touch other systems?**

Two other systems need configuring. On the Connect step of Managed authorization (the setup for Enterprise-managed auth on Team and Enterprise plans, reached from Organization settings > Connectors), choosing IdP-managed as the Identity source means your identity provider signs users into the connector. First confirm your identity provider connection. Then follow the setup guide to configure Enterprise-managed auth for this connector in your identity provider, and to enable managed auth in the connector's own admin settings. Click "Run test" to confirm that the connection works. The Roles and Scopes steps come next.